`BetaManagedAgentsSessionAsyncTools` is a session setting in the beta Sessions API for Claude Managed Agents. It states whether the agent can keep working and respond to messages while its tool calls run. The type has an Enabled and a Disabled variant, but it is an open union, so clients must tolerate variants they do not recognize.

```
BetaManagedAgentsSessionAsyncTools =
  BetaManagedAgentsSessionAsyncToolsEnabled or
  BetaManagedAgentsSessionAsyncToolsDisabled
```